Revisions in Anthropic's `k12-lesson-differentiation` skill begin with a re-read of `references/output.md`, the file of hard content requirements, before any revision turn. Claude then makes targeted edits to `differentiation.json`, the baseline from which all the documents are built, ahead of touching the documents themselves. Shared content is edited once, in `shared`, and every document that pulls that content follows identically.